**Can I make my own color scheme for Claude Code? None of the built-in ones suit me.**

Yes. Claude Code reads custom color themes from `~/.claude/themes/`, where each `.json` file defines one theme. A theme has two parts: `base`, which names a built-in preset to start from, and `overrides`, a map of the color tokens you want to change.

You can run `/theme` in a session to create one, or write the JSON file yourself. The directory is read at session start and hot-reloaded when files change, and your themes are listed in `/theme`. When you select a custom theme, Claude Code stores `custom:<slug>` as your theme preference.